One leftover sampling setting is enough to make a Messages API request fail with a 400 error, regardless of the Claude model being called, once the request uses API version `2026-10-21`. A configuration file carried over from `2023-06-01` is a likely place to find such a setting. The fields to delete are `temperature`, `top_p`, and `top_k`, all three of which that version removed as request parameters.